**Keeping a Claude tool class inside another Java class**

Nesting a tool class inside the class that uses it keeps related code together, and the Anthropic Java SDK allows this only when the nested class is marked `static`. A top-level class is the other permitted form. The rule exists because an object of the tool class has to be created and filled from the parameters of each tool call. That deserialization is done by Jackson Databind, package `com.fasterxml.jackson.databind`, which cannot create instances of a non-static inner class.

```java
class Assistant {
    // Not allowed as a tool: non-static inner class
    class LookupA { public String location; }

    // Allowed as a tool
    static class LookupB { public String location; }
}
```